Halfway through a remote cooking workshop, the organizer messages Kofi, who built the video page. She pressed record twenty minutes ago and wants to know where the video is and when she can get it.

Kofi's page uses cloud recording in the Zoom Video SDK for Web. The recording guide in the Zoom plugin, a partner-built Claude plugin in the anthropics/knowledge-work-plugins repository, says where the result goes: recordings are available in the Zoom portal, and they appear in the account after the session ends.

That gives Kofi both parts of his reply. The place is the Zoom portal, and the time is once the workshop session is over. Until then he can confirm that capture is running by calling `recordingClient.getCloudRecordingStatus()` and comparing the result with `RecordingStatus.Recording`, where `recordingClient` comes from `client.getRecordingClient()` and `RecordingStatus` is imported from `@zoom/videosdk`.